**Base64, URL or file ID: does the choice matter once I forbid Claude from resizing?**

*Requests in my batch job hold about ten images each, so debugging ease counts.*

It matters in two ways for images marked `"transformations": { "oversized_image": "error" }`.

Embedded base64 images are identified by position in the rejection, with a prefix such as `messages.0.content.0`. You can also test them ahead of inference through the Token counting endpoint.

Images supplied by URL or file ID are checked only at Messages time, after their bytes have been fetched. Their rejection carries the same message minus the leading position, so it doesn't say which of your images was too big. Token counting can't pre-check them, because it rejects URL and file ID images instead of fetching them. For easier diagnosis, embed the images.